**Q: What are the principles Claude Academy teaches for teams where people and AI agents work together?**

Claude Academy's course "Building Effective Human-Agent Teams" names four principles of a healthy human-agent team, meaning a team in which people and AI agents share the work:

1. Clear roles
2. A written north star, which is the goal the team is working toward
3. Gradual release, which the course pairs with granting agents autonomy in proportion to the reliability they have demonstrated
4. The right information access

The lesson on what a strong team looks like asks learners to be able to apply all four, and also to explain how work changes when a team moves from single-player AI to multiplayer AI.